# Sessions that inherit their lifetime from something else

The Compliance API gives Claude Enterprise organizations access to session transcripts, where a session is a single conversation with Claude. Two different mechanisms decide how long a transcript lasts, and which one applies follows from where the session ran.

Local sessions, which run on users' machines, are governed by a clock. The default is 6 years. An organization that has set a finite custom conversation retention period gets that period instead, and an organization with HIPAA readiness enabled gets 30 days.

Remote sessions, such as Cowork in the cloud, have no default retention period. Many of them are tied to a parent object, and they disappear when the parent does:

| Parent | What its deletion removes |
| --- | --- |
| A chat | The cloud sessions that Claude started from that chat |
| A scheduled task | The sessions that the task's runs started |
| A project in the new projects experience, deleted by a user | The sessions of its conversation and its threads |
| The same kind of project, deleted through the Compliance API | Its remote sessions |

The first row contains an indirect clock. A chat can be deleted by the organization's custom conversation retention period, and the cloud session started from it goes at the same time, even though the session had no default period of its own.

The session endpoints take no part in any of these deletions. Both families are read-only, so neither a local nor a remote session can be deleted through them. They cannot undo a deletion either: after a remote session is deleted, the remote session endpoints stop returning it, and the Compliance API has no way to recover its transcript.